Ruby LSP, a plugin for Claude Code, includes formatting support that keeps Ruby code consistent. Formatting runs either on save or on demand. It includes range formatting, which applies to a chosen part of a file, and on-type completion of `end` tokens, which supplies the closing `end` keyword during typing. The plugin is built on Shopify's open-source Ruby LSP implementation.